A team calling Claude through Google Cloud's Agent Platform may ask where copies of covered prompts and responses end up. The answer is Cloud Storage buckets inside the team's own Google Cloud project, where the copies sit in encrypted form. This storage arrangement is part of Enterprise Frontier Safeguards, abbreviated EFS, which is in beta.